**Q: Reading the user profile Action URLs types in the Claude API. `UserProfileAction` is a union of several action kinds that I switch on by `type`, correct?**

Partly. `UserProfileAction` is discriminated by its `type` field, so `type` is the field that identifies the kind of action. It describes the action that the person who opens the Action URL takes. The part about several kinds is mistaken, though, because the definition lists a single variant:

```
UserProfileAction = UserProfileEnrollEndUserAction
```

That one variant, `UserProfileEnrollEndUserAction`, is the object whose `type` is `"enroll_end_user"`. Action URLs themselves are links, created with `POST /v1/user_profiles/{user_profile_id}/action_urls`, that send a profile's end customer to the Verification Portal.